# Briefing: Permissions, Display, Conversation Length and Web Access in Claude Code 0.2.x

**Subject.** Changes to Claude Code, Anthropic's agentic coding tool, in releases 0.2.21, 0.2.26, 0.2.30, 0.2.47 and 0.2.53, grouped by theme.

**Permissions and keys.** Tool permissions gained a dedicated command in 0.2.26, `/approved-tools`. Key storage changed in 0.2.30, which moved API keys into the macOS Keychain. That storage change applied to Mac only.

**Display.** Two releases altered what appeared on screen. Diffs were shown at the word level from 0.2.26, for improved code readability. An ANSI color theme followed in 0.2.30, with better terminal compatibility as its stated purpose.

**Finding commands.** Fuzzy matching appears twice in the changelog. The only entry under 0.2.21 is fuzzy matching for /commands, and 0.2.26 lists fuzzy matching for slash commands among its three changes.

**Conversation length.** Automatic conversation compaction arrived in 0.2.47. Its stated aim was infinite conversation length, and users could toggle it with `/config`.

**Web access.** Release 0.2.53 introduced a web fetch tool, with which Claude could view URLs that the user pasted in. Searching the web was a separate and later addition, listed under 0.2.105.

**Summary by release.**

- 0.2.21: fuzzy matching for /commands
- 0.2.26: `/approved-tools`, word-level diffs, fuzzy matching for slash commands
- 0.2.30: ANSI color theme, macOS Keychain storage on Mac
- 0.2.47: automatic conversation compaction
- 0.2.53: web fetch tool